**Skill visibility entries in `.claude/settings.local.json`**

Claude Code's local settings file, `.claude/settings.local.json`, may contain a `skillOverrides` object that you never typed by hand. That object maps skill names to `"on"`, `"name-only"`, `"user-invocable-only"`, or `"off"`, which control what Claude sees and what `/` autocomplete shows. This file is where those values are written when you change them through the `/skills` menu.

```json
{
  "skillOverrides": {
    "legacy-context": "name-only"
  }
}
```